# Questions about permissions in Claude Duet for Mac

**Which permissions does macOS ask about?**
It asks before Claude Duet for Mac sends notifications or uses your microphone, camera, photos, location, calendars, or reminders.

**Where do I change an answer?**
Go to System Settings > Privacy & Security and System Settings > Notifications.

**What can Claude do with Calendar and Reminders?**
On Pro, Max, and Ultra plans in the United States, once you allow it, Claude can read, add, change, and delete events and reminders on your Mac. Settings > This Mac decides whether it asks first.

**Does choosing Always stop every question?**
No. Claude still asks before it deletes, changes more than five items at once, changes an event with invitees, or changes a whole repeating series. It can also ask when the chat isn't on screen, for example when the message came from your phone.

**Can it find someone in my Mac's contacts?**
Not yet. Contact lookup isn't in the Mac app.

**Who sees the menu bar status?**
A short status like "In a call" appears only in your own menu bar. "Show your status in the menu bar" is in Settings > General and starts off. Turn on "Show Claude Duet in the menu bar" before using it.

**What does the app check for that status?**
It checks your last typing, clicking, or scrolling, the app in front, and other apps' microphone use and calls. It also checks screen mirroring, screen lock, sleep, the screen saver, user switching, connected displays, power, and time zone.